`anthropic_beta_agent` is a data source in the Anthropic Terraform provider, which is in public beta and is installed from the source address `anthropics/anthropic`. It reads one Claude Managed Agents `agent`. The data source has a single required argument, `agent_id`, a String holding the unique identifier of the agent to retrieve. Its other arguments are optional.

```hcl
data "anthropic_beta_agent" "example" {
  agent_id = var.agent_id
}
```